A chess-coaching platform written in PHP lets a coach link both a personal and a club account on the same tool server. Saving the first succeeds; saving the second into the coach's credential store comes back with a 409.

The store is a Claude Managed Agents vault (beta), and each credential in it has a key that must be unique among the vault's active credentials. MCP credentials are keyed by `mcp_server_url`, environment variable credentials by `secret_name`. Both accounts point at one URL, so the second is a duplicate. To swap accounts, archive the first credential and create the other. The rule is per vault, so a separate vault can hold the same URL, though when several of a session's vaults match, the first match wins.

PHP spells the keys `mcpServerURL` and `secretName`. Java uses `mcpServerUrl` and `secretName`, C# `McpServerUrl` and `SecretName`, Go `MCPServerURL` and `SecretName`.